Every morning Noor, a content coordinator at a hotel group, opens the Content folder to see whether a newly approved brief has arrived, then starts the drafting by hand. On busy days she forgets.

A scheduled task in Claude Cowork takes over that routine. She can ask Claude to set one up, or open Scheduled in the sidebar. Having already customized /draft-content, the drafting skill from the Marketing plugin, she sends:

```
Set up a scheduled task for every weekday at 9am: check Content for new briefs and run /draft-content on each, writing the full content set to a campaign subfolder.
```

Once the task is active, it checks Content for new briefs each weekday at 9am, runs /draft-content on each one, and writes the blog, landing page, emails and ad copy to a campaign subfolder.